**On-call runbook: error alerts from a service that calls the Claude Messages API**

Use the HTTP status and error type in the alert to pick a row, then follow the notes below.

| Status | Error type | Meaning | Does retrying help? |
| --- | --- | --- | --- |
| 500 | `api_error` | Temporary Anthropic service issue, or a bug in API processing | Yes |
| 529 | `overloaded_error` | High API demand, or service capacity reached | Yes |
| 429 with `error.details.error_code` = `enforced_spend_limit_reached` | `rate_limit_error` | The usage tier's monthly spend cap was reached | No, not until access resumes |

**500 alerts.** Retry with exponential backoff, meaning that the pause grows after each failed attempt. When the 500s continue, open status.anthropic.com and check it.

**529 alerts.** Exponential backoff is again the first response. Three further measures are available when overload errors keep arriving:

1. Send the traffic to a different model; Haiku is often less loaded.
2. Spread requests out over time so they do not arrive in a burst.
3. Implement request queuing in the service.

**Spend-cap alerts.** Although 429 is normally a retryable status, this case is the exception. The response has no `retry-after` header, and every retry fails until access resumes. Pause the retry loop and tell the owner of the organization's account that the monthly cap was reached. The `enforced_spend_limit_reached` code is how the Messages API marks this case, so match on it before treating a 429 as ordinary throttling.